1Password for Claude includes two safeguards that apply after a login is filled. First, 1Password checks the page to confirm that no credentials were exposed. Second, if the submission fails, 1Password clears the values it filled before returning control. The integration is in beta for paid Claude plans and works with Claude Desktop on macOS and Claude in Chrome.